`Workflow` is the Claude Code tool that runs a dynamic workflow. A dynamic workflow is a script that orchestrates many subagents in the background, where a subagent is an agent with its own context window. The workflow returns a single consolidated result. By comparison, the `Agent` tool spawns a subagent to handle a task.